A backend lead, Amara, has spent an afternoon hand-writing firewall rules so that Claude Code, running in an editor-managed Docker environment, can reach only a few hosts. She suspects someone has already done this work.

The claude-code repository publishes an example dev container that she can start from. A dev container is a Docker container managed by VS Code or a compatible editor, with the project mounted in, and this example comes with a default-deny iptables firewall. Amara copies it into her repository and adjusts three things to fit her environment: the firewall allowlist, the base image, and the pinned Claude Code version. She should choose allowlist entries with care, because a session that can reach the network can leak data Claude can read, whichever isolation approach is used.